On an aging build machine, Samir runs Opus 5 in Claude Code with extended thinking off and effort at `xhigh`, and every request fails. The same settings work on his freshly updated laptop. The old machine prints:

```text
API Error: 400 output_config.effort 'xhigh' is not supported when thinking is disabled on this model. Use effort 'high' or below, or enable thinking.
```

That text is the API's own message, which Claude Code showed before v2.1.242. The failures themselves trace to behavior before v2.1.251, when Claude Code sent each request at the effort level the user set, so Opus 5 rejected every request above `high` with thinking turned off.

Claude Code now sends effort `high` instead to models it knows reject the combination, such as Opus 5, so the laptop's requests actually run at `high`. On the old install, Samir can lower effort to `high` or below, or turn thinking back on.